**`-u` and `x-amz-security-token` in cURL calls to Claude on Bedrock**

`-u` and the `x-amz-security-token` header carry the AWS credentials of a cURL request to Claude on Amazon Bedrock's `bedrock-runtime` endpoint. The `-u` flag passes the access key ID and secret access key, joined by a colon, for SigV4 request signing. The header passes the session token. A `content-type: application/json` header describes the body.

```bash
curl https://bedrock-runtime.us-west-2.amazonaws.com/model/global.anthropic.claude-opus-5-6/invoke \
  --aws-sigv4 "aws:amz:us-west-2:bedrock" \
  -u "$AWS_ACCESS_KEY_ID:$AWS_SECRET_ACCESS_KEY" \
  -H "x-amz-security-token: $AWS_SESSION_TOKEN" \
  -H "content-type: application/json" \
  -d '{
    "anthropic_version": "bedrock-2023-05-31",
    "max_tokens": 1024,
    "messages": [{"role": "user", "content": "Hello, world"}]
  }'
```